Two teams want cheaper Claude-powered apps, but only one of them can score quality with an eval. That team can pursue lower cost while confirming that quality stays equal or improves, which makes the eval-driven cost-reduction search its procedure. The other team has nothing to measure quality against. It should start with caching, proceed through input trim, agent-loop hygiene, output, batch and effort, and change the model only at the end. This sequence is the no-eval cost checklist.